A token that administers a Claude organization yet is unable to call Claude comes from one particular `ant` CLI sign-in. It is the path for admins whose attempt with `--admin` was refused with the message `This organization doesn't allow signing in without an API key`. In that case the sign-in commands are run again, replacing `--admin` with `--scope "org:admin"`:

```bash
ant auth login --profile admin --scope "org:admin"
```